**Q: Sanity check from someone who has used a few SDKs: the Zoom Video SDK's `canStartRecording()` gives back an error code rather than a bool, like the other recording calls?**

Yes. On `IZoomVideoSDKRecordingHelper`, the SDK's cloud recording helper, `canStartRecording()`, `startCloudRecording()`, `stopCloudRecording()`, `pauseCloudRecording()` and `resumeCloudRecording()` each return a `ZoomVideoSDKErrors` value. You test for success by comparing that value with `ZoomVideoSDKErrors_Success`. The Windows cloud recording example in the Zoom plugin (Anthropic's knowledge-work-plugins repository) does it this way:

```cpp
ZoomVideoSDKErrors err = m_recordingHelper->canStartRecording();
if (err == ZoomVideoSDKErrors_Success) {
    return true;
}
```

The example's own `RecordingManager` class turns these codes into `bool` results for its callers.